A weather dashboard agent renders a temperature chart, and its developer doesn't want Claude to depend on the picture alone for the precise values. With a TypeScript custom tool in the Claude Agent SDK, one result can carry both. The chart goes in the `content` array as an image block, and the numbers go in `structuredContent`, an optional JSON object whose values Claude can read as exact fields. Here `chartPngBuffer` is a `Buffer` holding the rendered PNG bytes:

```typescript
return {
  content: [
    {
      type: "image",
      data: chartPngBuffer.toString("base64"),
      mimeType: "image/png"
    }
  ],
  structuredContent: {
    series: "temperature_2m",
    unit: "fahrenheit",
    points: [62.1, 63.4, 65.0, 64.2]
  }
};
```

When the `tool()` handler succeeds, Claude gets the JSON plus the image. The `data` field takes raw base64 with no `data:image/...;base64,` prefix. This pattern doesn't carry over to Python's `@tool` decorator, which doesn't forward `structuredContent`.